**If I move my agent from `claude-haiku-4-5-20251001` to `claude-opus-5-6`, do memory stores stop being a beta feature?**

No. Memory stores, the Claude Managed Agents feature that gives an agent persistent memory across sessions, carry beta status whichever model runs the agent. That holds for `claude-opus-5-6` as much as for `claude-haiku-4-5-20251001`, `claude-sonnet-4-6` or `claude-fable-5-2`. Pick the model on other grounds, because the choice doesn't change the feature's status. Memory store requests also need a beta header with any of these models: `agent-memory-2026-07-22` on the Claude API, Claude Platform on AWS and Claude Models on Google Cloud (Anthropic managed), or `managed-agents-2026-04-01` on Amazon Bedrock.